`allowedHttpHookUrls` and `httpHookAllowedEnvVars` are allowlists that limit Claude Code HTTP hooks, the hook handlers that receive event JSON as a POST request body. When `allowedHttpHookUrls` is defined, Claude Code runs an HTTP handler only if its URL matches the merged allowlist. When `httpHookAllowedEnvVars` is defined, only the environment variables on that list are interpolated into hook headers. Set them in managed settings to cover hooks your organization deploys; for other hooks, any settings file works.